`/create-docker-mcp-tunnel` (mcp-tunnels plugin) generates a self-signed CA for the tunnel: an RSA 2048 key and a certificate valid 3650 days, with subject `/CN=mcp-tunnel-ca`. The three `-addext` extensions are spelled out so that the CA satisfies the tunnel's certificate requirements whatever defaults the distro's `openssl.cnf` carries.

```bash
openssl req -x509 -newkey rsa:2048 -nodes \
  -keyout data/ca.key -out data/ca.crt \
  -days 3650 -subj "/CN=mcp-tunnel-ca" \
  -addext "basicConstraints=critical,CA:TRUE" \
  -addext "keyUsage=critical,keyCertSign,cRLSign" \
  -addext "subjectKeyIdentifier=hash"
```